`CLAUDE_ENV_FILE` and SessionStart hook environment files began to apply on Windows in Claude Code 2.1.111, where they had previously been a no-op, meaning they had no effect. The same version corrected Windows permission rules. Rules with drive-letter paths became correctly root-anchored, and paths differing only by the case of the drive letter were recognized as the same path.